**Is httpx2 just httpx version 2?**

*I keep seeing `httpx2` around the `anthropic` package. I read it as a version number and figured my existing `httpx` objects are interchangeable with it.*

`httpx2` is its own package: an API-compatible fork of `httpx`, and the library the Anthropic Python SDK sends its requests with. The APIs match, but the two packages are distinct, which has two practical effects.

The `http_client` argument must be an `httpx2` client. Hand it a client from the `httpx` package and you get a `TypeError`. `DefaultHttpxClient` and `DefaultAsyncHttpxClient`, the SDK's preconfigured clients, are the recommended values.

Tracing and mocking tools that patch `httpx` itself, such as `respx` or Sentry's `httpx` integration, miss the SDK's requests by default. Calling `httpx2.alias_httpx()` once at startup, before anything imports `httpx`, lets them work.